Sergei Walker leads a team whose pull requests go through Code Review. Two things in its comments have slowed him down. A suggested fix would change a function that other modules rely on without mentioning what had to stay intact, and a comment pointing to a second spot in the code trailed off in a cut-off stub.

The Claude Code 2.1.273 release improved Code Review on both counts. When other code depends on the behavior being changed, a suggested fix now says what the fix must keep working. When a review comment points to a second affected location, it states that location's issue in a full sentence. Sergei's developers can read what to preserve before applying a fix, and they get a complete description of the problem at the second location.